The Sales plugin for Claude is a set of ready-made skills for sales work. According to Anthropic's Claude for sales page, it covers account research, call prep, call summaries, competitive intelligence, pipeline review, and forecasting. The skills are configurable to a team's methodology, stages, and templates. Teams start from these skills and can add their own playbooks, plays, and qualification frameworks.